**Q: I restarted the backend of Simple Chat App, the Claude Agent SDK demo, and every conversation vanished. That's expected rather than something I broke, yes?**

Yes, that is expected. Simple Chat App in anthropics/claude-agent-sdk-demos stores chats in memory, so its data is lost when the server restarts. The storage code is in `server/chat-store.ts`. For production use, the README suggests replacing the in-memory `ChatStore` with a database. It adds that keeping Agent Sessions across server restarts also requires persisting and restoring the SDK's conversation transcripts, because the SDK maintains internal state for multi-turn conversations that must be synced with your storage.